# Choosing a Claude Console role for an engineer

Three organization roles in the Claude Console are natural candidates for someone who writes code: Claude Code User, Limited Developer, and Developer. All three can use the playground and Claude Code, and all three can view MCP (Model Context Protocol) tunnels. The questions below separate them.

**Does the person need anything beyond the playground and Claude Code?**
If not, pick Claude Code User. That role covers the playground, Claude Code, access to the Claude Code workspace in your organization, and viewing MCP tunnels. Managing API keys is not among its listed permissions.

**Will the person set up integrations or track spending?**
Consider Limited Developer. On top of the playground, Claude Code, and tunnel viewing, a Limited Developer can:

- manage API keys and webhook endpoints
- view usage and cost data
- manage vaults and credentials

**Must the person also look at session traces or download files?**
Then the answer is Developer. A Developer manages API keys, webhook endpoints, vaults, and credentials, sees usage and cost data, uses the playground and Claude Code, and views MCP tunnels. The role also includes viewing session traces and downloading files.

The word "Limited" can suggest a large gap between the two developer roles, but the difference comes down to those two permissions. Everything listed for Limited Developer is also listed for Developer, and Developer adds only session traces and file downloads. An engineer who manages keys and credentials but has no use for traces or downloaded files is fully served by Limited Developer.